**Q: Our firm runs Redtail for CRM and Addepar for portfolios. Am I right that the Claude for Financial Advisors meeting prep can read both?**

Yes, both are among the systems that the plugin's `pre-meeting` skill names. For CRM context it pulls from Salesforce, Redtail or Wealthbox. For portfolio data it pulls from Orion Connect, Addepar or Envestnet/Tamarac. Two further categories each have one named provider: custodial data comes from the custodian, Schwab, and estate and tax status comes from the estate platform, Wealth.com. The Anthropic plugin holds no client data itself. It reaches these systems through third-party connectors when an advisor runs the skill to prepare for a client review.